Seventy hours a week is the saving Anthropic reports for a single analytics function doing AI-assisted analytics and query handling. That function belongs to IG Group, the global online trading and financial services firm. The figure covers analytics only; Anthropic's guide to Claude for the financial industry says internal processes were streamlined across IG Group's teams more broadly.